**Is the conversation the only thing recorded in a thinking block's `signature`, or is there more in there?**

There is one more item: the model that produced the block. On preserved-thinking models such as Claude Haiku 5.5 and Opus 5.5, the `signature` records both the conversation (the top-level `system` prompt, the set of `tools` and the preceding messages) and the producing model. The Claude API then asks two separate questions. The conversation match, known as preserved thinking, asks whether what you sent agrees with the record. A separate model check decides whether the model now handling the request can read the block at all. When you debug a conversation that changes models, treat an unchanged history as answering only the first question.